Accuracy, the share of all cases answered correctly, is treated by Claude Platform's eval health checklist as the weaker metric when used alone on a classification-style eval containing both positive and negative cases. In that situation the checklist prefers precision (how many predicted positives are real), recall (how many real positives are caught) and specificity (how many real negatives are correctly rejected). The preference is part of the class balance check.